**No workspace limit, a new policy condition, and an ARN sent back**

On AWS, a platform's customer leaves their key unrestricted by workspace and sets a condition on organization and user profile. The platform fills in both placeholders before the customer sees them, and receives only the key's ARN in return.

```json
"StringEquals": {
  "kms:EncryptionContext:anthropic:org_uuid": ["<ORGANIZATION_UUID>"],
  "kms:EncryptionContext:anthropic:user_profile_id": ["<USER_PROFILE_ID>"]
}
```

This JSON takes the place of the standard `StringEquals` block from Anthropic's guide in the AWS KMS key policy of a customer-held key for Enterprise Frontier Safeguards (EFS) on Claude Platform.